**I noticed a pin event for an artifact in our organization's Claude activity feed. Did pinning just open that artifact up to everyone?**

Pinning does not change who can open the artifact. In the Compliance API feed (`GET /v1/compliance/activities`), a `claude_artifact_organization_pin_updated` activity records that an artifact was pinned so that members see it first among the organization's shared artifacts. The same type is used when the pin is removed.

The `action` field distinguishes the cases with `pinned`, `unpinned` or `unspecified`, and `claude_artifact_id` names the artifact. If the pin is for a particular group, `group_id` holds that group's tagged ID; the field is absent when the pin is for the whole organization.